The alts-brief skill in Anthropic's Claude for Financial Advisors plugin, which prepares a brief on a client's alternative investments, sets two data-handling rules among its Important Notes. The first reads: A zero is not the same as "not reported". The second reads: An empty result is an answer, not a gap to fill. Claude is therefore to keep a reported value of zero distinct from a value the platform did not report, and to treat a platform read that returns nothing as a finding in itself.